**`inline-tools-2026-09-15` and `mid-conversation-tool-changes-2026-07-01`**

These two Claude API beta headers are alternative ways to enable `tool_addition` and `tool_removal` blocks, and either one is enough. The blocks add or remove a tool partway through a conversation and keep the prompt cache, whereas adding or removing an entry in the top-level `tools` list invalidates the tools, system and messages caches. They work on Claude Opus 4.8, 5, 5.5 and 5.6, Fable 5, 5.1 and 5.2, Mythos 5, 5.1 and 5.2, Sonnet 5.5 and 5.6, and Haiku 5.5. Claude Sonnet 5 does not support them.